`--features admin` is the Cargo option that enables Admin API methods in the Anthropic Rust SDK. Include it when you add the crate:

```bash
cargo add anthropic --features admin
```

A Rust program needs the `admin` feature before it can script customer-owned storage setup on Google Cloud Storage. Customer-owned storage belongs to Enterprise Frontier Safeguards (EFS), which is in beta on Claude Platform, and it keeps a workspace's Sealed Safety Data in a bucket in your own cloud account. The feature supplies the methods, and each request still needs an access token with the `org:admin` scope.